After updating Claude Code, Emeka finds that every single request ends in `Connection dropped`. His team routes model traffic through its own LLM gateway, `ANTHROPIC_BASE_URL` still points at it, and nobody has touched the gateway.

He should check whether the gateway and its upstream accept the fields of Claude Code's tool search feature. By default, Claude Code sends `defer_loading` tool fields and `tool_reference` blocks, together with the `anthropic-beta` header that enables them. Both the gateway and the upstream behind it need to accept these.

The timing may come from a version change. Before v2.1.304, tool search was off behind a gateway unless it was turned on with `ENABLE_TOOL_SEARCH`. If Emeka moved from an earlier version to v2.1.304 or later without ever setting that variable, his gateway is now receiving fields that Claude Code didn't send it before.